Amara built a terminal chat app in Go that shows Claude's replies as they stream. Her users can type at any time, and she appends their text at once. Occasionally, just as the history is being summarized, the stream dies with an error.

She uses the Anthropic Go SDK's streaming tool runner, created with `NewToolRunnerStreaming()`, and schedules compaction through `CompactBeforeNextTurn()` with the `compact-2026-09-04` beta. The compaction response is about to replace `Params.Messages`, so replacing or appending to that field while the response streams ends the stream with an error. Her messages are kept when this happens. Other params can still be changed during that time.

The fix is to hold user input until the turn's events have been consumed. At that point `runner.LastMessage()` gives her the compaction message, and she can append what the user typed.